The finance lead at a wedding venue booking site wants evidence that the long venue catalog is being reused between Claude calls. The developer already marked it for prompt caching, the Claude API feature for reusing repeated prompt content, but has only a hunch to report.

The evidence sits on every message that the Anthropic PHP SDK returns. Its `usage` object carries two cache fields, `cacheCreationInputTokens` and `cacheReadInputTokens`, and those are the values to check when verifying cache hits.

```php
$message = $client->messages->create(
    model: 'claude-opus-5-6',
    maxTokens: 16000,
    system: [
        ['type' => 'text', 'text' => $venueCatalog, 'cacheControl' => ['type' => 'ephemeral']],
    ],
    messages: [['role' => 'user', 'content' => 'Which barns seat 120 guests?']],
);

echo $message->usage->cacheCreationInputTokens . "\n";
echo $message->usage->cacheReadInputTokens . "\n";
```

Logging both numbers for each Claude Opus 5.6 request gives the finance lead token counts in place of a hunch.